# Decision guide: using Aqua on a codebase that already exists

Aqua is a plugin from the Claude plugin marketplace that organizes development into AQUA stages. According to its listing, the workflow begins with adaptation of existing code or with stack research, moves to deployment setup and cold start, continues with toolkit and agents, and finishes in a feature loop built on GitHub Spec Kit, Ponytail and security skills. Two questions determine the route that an existing project takes.

**Does the code already exist?**

When it does, the relevant item is `aqua-adapt`, which is AQUA stage 1 for existing code. It is used in place of three stages: Discover, Deploy and Init. It surveys the code and brings the project into AQUA, with the purpose that later work carries on as if AQUA had built the project.

**How big is the next piece of work?**

Features and changes in an AQUA project are built by `aqua-feature`, which is stage 6. Its first step is to size the work, and the size selects the path.

- A small change follows a lean path under Ponytail, one of the components on which the feature loop is built.
- A large feature follows a fuller path that includes research and at least 3 questions.

The number 3 is a minimum and applies to the path for large features.